A line in `x-server-mounts`, a list in `docker-compose.yml`, mounts a credential file into the self-hosted Claude Managed Agents server container. Place the file beside `docker-compose.yml`, then add an entry like this one:

```yaml
- ./gcp-key.json:/etc/cma-server/gcp-key.json:ro
```

What follows the first colon, `/etc/cma-server/gcp-key.json`, is the file's path inside the container. Give that path as the variable's value in `.env`, or as the value of the setting that names the file, and run `docker compose up -d`.